A first test of Claude API federation from a fresh AWS account can stop at the token request, with `GetWebIdentityToken` returning `OutboundWebIdentityFederationDisabledException`. The cause is a flag that covers the whole AWS account and is off by default, and STS-based Workload Identity Federation (WIF) cannot obtain its token until someone enables it. The fix is on the **IAM > Account settings** page of the AWS console, where the flag is labeled **Outbound web identity federation**.